# Handoff notes: the TypeScript research agent and its message threads

**How it talks to Claude.** The agent runs on the Claude API. Chat turns go through the TypeScript SDK thread helper, which manages a message thread (beta, header `message-threads-2026-08-12`) so that most requests carry only new messages. Server-side fallback is on for every request of the thread.

**Background jobs.** These use the SDK's beta tool runner. We never configured a thread for it, but the runner uses one by default. Because it creates its own thread, it defaults to the `continue_unthreaded` behavior and carries on without `thread` after a `thread_unsupported_request` error. To run a job with no thread, say so at creation:

```typescript
toolRunner({ ..., thread: false })
```

**Large requests after a fallback are expected.** When `usage.iterations` holds a `fallback_message` entry, a fallback model wrote the response. The helper keeps it, unlike a refused turn, and makes the next turn a create request with the full conversation and our original `model` and `fallbacks`. No 404 precedes it. The API stores none of the fallback turns, so this repeats until the requested model answers, and then continue requests resume. To settle on the fallback model, start a new thread from `thread.params` with that `model` and no `fallbacks`.

**Code that you now own.** The helper does not do these things:

1. Move a conversation to a fallback model.
2. Retry a stream that dropped.
3. Send only a compaction summary.
4. Handle `thread_fingerprint_mismatch`, or `thread_unsupported_request` under the default setting.
5. Resend messages from a call that failed before a response started.